`ant` CLI 1.9.0 was released on 2026-05-19 with one listed feature: client support for self-hosted sandboxes in CMA, the abbreviation for Managed Agents. The support came with sandbox helpers. A later release of Anthropic's command-line tool, version 1.26.0 on 2026-08-19, added API support for self-hosted sandbox memory.